**Getting an eval template in CI, where questions can't be asked**

Setting up a test suite for a Claude Code plugin normally happens through questions: `claude plugin eval init` asks about the plugin, and it requires a terminal to do so. For a CI job, request the blank template, which is the alternative to that question-driven setup. On Claude Code v2.1.269 or later, add `--bare` and a name:

```bash
claude plugin eval init --bare <name>
```